**Can a hotel chain's concierge agent stay on its current cloud?**

The platform engineer for a hotel group wants Anthropic-style hosted agent loops for a guest-request assistant, and her manager asks two things: is the feature finished, and where is it offered?

The feature is Claude Managed Agents, which replaces a hand-written agent loop with managed infrastructure. Its status is beta, and its beta header is `managed-agents-2026-04-01`. Four platforms offer it, each in beta:

- Claude API
- Amazon Bedrock
- Claude Platform on AWS
- Claude Models on Google Cloud (Anthropic managed)

The two AWS-related entries are separate platforms, so she should confirm which one the hotel group uses. If it is Amazon Bedrock, parts of the standard migration guidance don't apply as written, and she should read the Claude Managed Agents for Amazon Bedrock guidance before porting any code.